Paying less and knowing the price in advance are separate goals, and a TypeScript application on the Claude API reaches them with separate tools. If the aim is to reduce what you pay for context sent over and over, use prompt caching by adding `cache_control: { type: "ephemeral" }` to `client.messages.create`; the first request still costs the full amount. If the aim is to forecast the input cost of a request you have not yet made, use token counting: await `client.messages.countTokens` and multiply its `input_tokens` by the model's per-token input price, which is $0.000004 for `claude-opus-5-6`.